**Pro or Pro Plus subscription and OAuth sign-in for a Claude document plugin**

A Pro or Pro Plus subscription is the stated requirement for one document-publishing plugin in the Claude marketplace on claude.com. The connection itself is made through the OAuth authorization protocol, and the account involved is the one the user holds with the service that shares the plugin's name. Both details belong to grtwo-docs, which lets users publish and manage shareable documents directly from Claude after connecting a grtwo-docs account.